Killing idle containers is the orchestrator's job, because the server inside them will not shut itself down. Anyone deploying the claude-cookbooks research agent from Anthropic on Docker, Modal or Kubernetes has to handle that outside the server. The rule appears under the heading LIFECYCLE in the interface contract of `claude_agent_sdk/hosting/README.md`, which reads: "The server does not self-terminate."